**Signing in to an Amazon Bedrock proxy through an identity provider**

Signing in to an Amazon Bedrock proxy with an identity provider takes two steps in an organization managed in Anthropic's Enterprise Admin Console, and the order matters. The admin's step comes first: registering the `/gateway-sign-in/callback` address. The user's step follows, which is to run the `/login` command. Claude Code, Anthropic's agentic coding tool, has offered this sign-in route since version 2.1.336.